**`--debug` in the Claude Code GitHub Action**

`--debug` enables debug output from Claude Code. It is one of the common CLI arguments used with the Claude Code GitHub Action, the `anthropics/claude-code-action` step that runs Claude Code inside a repository's workflows. Like the other CLI arguments, it is supplied through the `claude_args` input, and it can be combined with them in the same string.

```yaml
claude_args: "--max-turns 5 --debug"
```